**Pair diff is finally clean. Am I done verifying?**

Not yet: the pair diff is only the first stage of measuring a preserved-thinking fix on the Claude API (models such as Claude Fable 5.2 or Claude Mythos 5.2). It shows that `prefix_diff.py` finds no edits left between the two requests where the conversation first broke.

Next, re-run the replay probe, which counts dropped `thinking` blocks, on the same slice of test conversations. Compare two numbers against the previous kept state of the harness: the share of conversations with a break, and the turn of the first break. A third stage applies when you have a quality eval and the change is one of the kinds that affect behavior. In that case, re-run the eval too.